Serving both the general public and trusted organizations doing dual-use cybersecurity and biology work led to two packages of one Anthropic model. The public version carries additional safeguards and is named Claude Fable. The version for trusted organizations, restricted to those under Project Glasswing, is named Claude Mythos. Limited data retention is a requirement for using either one safely, according to Anthropic's July 24, 2026 model selection article. Because the underlying model is identical, Fable and Claude Mythos both belong to the Mythos class.